**I'm writing a parser for the member-list call on the Claude API. What top-level fields should I expect, and can any be null?**

The beta List Users endpoint, `GET /v1/organizations/users`, returns four top-level fields:

- `data`: an array of `BetaOrganizationUser` objects, one for each member on the page.
- `first_id`: a string or null, holding the first ID in `data`.
- `last_id`: a string or null, holding the last ID in `data`.
- `has_more`: a boolean that indicates whether more results exist in the requested page direction.

Your parser should therefore allow null for `first_id` and `last_id`. Read `has_more` relative to the direction you are paging: it refers to later results when you move forward with `after_id`, and to earlier results when you move backward with `before_id`.